**Q: I work on voice products and assumed Hume AI went with Claude mainly to save money. Was price what decided it?**

Not according to Anthropic's Hume AI case study. Hume evaluated multiple AI models and chose Claude for its combination of capabilities, and the decision came down to Claude's vibe and natural conversational abilities. Founder Alan Cowen said, "Claude is very eloquent," and added, "It has a really good personality that people enjoy talking to." Cost appears in the case study as a result: prompt caching helped Hume reduce costs by 80%. The account of the selection refers to Claude in general, and the only specific model the case study names is Claude 3.5 Sonnet.